Wrong business, no actual transaction, personal attacks, or an obvious conflict of interest: these are the situations in which asking a platform to remove a customer review is considered worth the effort. Each is a case of the review clearly breaking the platform's own rules, which is the only condition under which a request is advised. The list appears under "Escalation" in the response-patterns reference for review-reputation, a skill of Anthropic's Small Business plugin.